**Is "signing in with Claude" stable enough to ship to all my customers?**

Treat it with caution. Signing in with Claude, the feature that lets people log in to your app with their Claude account, is a Beta Service. That means it is prerelease software, provided under your agreement with Anthropic (for example, the Commercial Terms of Service) together with the Service Specific Terms. While the beta lasts, its endpoints, its parameters and its behavior can all change, and Anthropic warns that it might not be suitable for production use. Weigh that before a full rollout, because an integration that works against today's parameters could need updates while the service is still in beta.